A QA lead reviewing a demo of AI stock research has two questions: how is the work on one company divided, and what checks that the result is good enough? The Research Desk workshop app, from Anthropic's anthropics/cwc-workshops repository, answers both with Claude Managed Agents features.

Division of labor uses the multiagent feature. Each filing analyst, the agent assigned to one ticker, coordinates two sub-agents: a financials extractor and a risk analyst. Checking uses Outcomes. Every analysis runs as a `user.define_outcome` against the rubric in `prompts/analyze_rubric.md`, so each analyst is graded by that rubric. The `prompts/` directory also holds the analysis task and the system prompts for the head of research, the analyst and the specialists. To watch one analyst closely, the lead can use **Scorecards → Analyze NVDA** in the app.